**Fixing a repeated mistake through the rulebook**

A mistake that recurs across many translated files is corrected by adding a single sentence to the rulebook and regenerating the batch it affected, under the process in Anthropic's July 16, 2026 article on migrations with Claude Code. Hand-patching code to match the rules is never done, so the rulebook expands as translation proceeds. Such patterns are spotted by a pair of agents working in separate contexts, with a third agent receiving the cases where they disagree. That pair are the adversarial reviewers of step 3.